Navigating, reading a page, clicking, typing and taking screenshots do not need five tool definitions on the Claude API. Claude gets `navigate`, `read_page`, `left_click`, `type`, `screenshot` and further member tools (single browser actions) from one entry in `tools`:

```json
{"type": "browser_toolset_20260801"}
```

Leave out `name` and send no beta header. This entry alone does not switch on `file_upload`, `read_network`, `read_console` or `javascript_exec`, which are disabled by default. Your application runs the browser, and Managed Agents doesn't support this tool.